Compaction, in its automatic form on the Claude API, relies on a threshold so that a long agent loop does not keep carrying its full history into each new request. Its payoff depends on session length. Anthropic tested it with an issue-triage agent on an earlier model without preserved thinking: the long run, which had 2.6 times the tokens of the short one, cost 32% less with compaction, whereas the 20-issue run saved little or nothing.